**Custom apps through the Fibery plugin**

The Fibery plugin for Claude covers cases where Fibery's views aren't enough: Claude can build a custom app on the user's Fibery data. The plugin's marketplace listing gives two examples, a step-by-step intake form and a dashboard ("a dashboard your CEO actually reads," in its words). According to the listing, the data stays in Fibery, with its permissions and history intact.